# Claude Voice Mode: Free Plan and Paid Plans Compared

On July 23, 2026, Anthropic updated voice mode, the spoken interface in the Claude apps, so that it runs on Claude Opus, Claude Sonnet and Claude Haiku and can reach connected tools such as Gmail and Slack. What a user receives depends on the plan.

| | Free plan | Paid plans |
|---|---|---|
| Models | Claude Haiku | Expanded models |
| Connected tools | One | All that the user has connected |
| Languages | All available | All available |

Voice conversations count toward a user's regular usage limits.

**Models.** The model picker is the control for choosing which model answers. It can be used in the middle of a voice conversation to switch from one model to another. Whichever model is selected, voice mode uses the fastest version of it, which Anthropic says keeps the conversation running smoothly.

**Tools.** A connected tool is a service that the user has linked to Claude. New tools are added in Settings > Connectors, which is available on the Claude mobile, desktop and web apps. A Free plan user can use one connected tool in voice mode, and a paid user who has connected both Gmail and Slack can use both. Before Claude uses a connected tool during a voice conversation, it asks the user for permission.